# Worked example: testing a local copy of a Claude Code plugin

Dana is editing a plugin named `review-tools` and loads her local copy into Claude Code with `--plugin-dir`. She meets five messages in one afternoon.

The first session reports `Plugin path not found: <path>`. She had mistyped the folder, so she corrects the plugin path that she starts the session with. Had the plugin been synced from claude.ai, the fix would have been to restart Claude Code and then run `/reload-plugins`.

With the path corrected, Claude Code prints `--plugin-dir copy of "review-tools" ignored: your organization requires its own copy`. Her organization requires its own copy of that plugin, so hers was passed over. She changes the `name` field in her copy's manifest to `review-tools-dev`, which lets her copy load too.

Next comes `hooks.json declares PreToolUse/PermissionRequest`. The events in her plugin's `hooks.json` belong under a `hooks` key, so she moves them there. In outline, with the hook definitions elided:

```text
{
  "hooks": {
    "PreToolUse": ...,
    "PermissionRequest": ...
  }
}
```

She then runs `claude plugin validate` and gets `<file>: changed while it was read`. Because that command printed the message, she reruns it. The same text anywhere else would have meant restarting the session.

Finally, Claude Code shows ``A plugin's `agent` setting is deprecated``. Her plugin still has an `agent` setting, and she records for her team that the setting is deprecated.